**Money's tight. Could I drop the commercial course, use the claude-for-legal bar prep skill instead, and have it tell me what's likely to be on the exam?**

The skill itself says no on both counts. `/law-student:bar-prep-questions`, part of the law-student plugin in Anthropic's claude-for-legal repository, describes itself as supplemental drilling. It states that it does not replace a bar prep course, because commercial courses have the full curriculum. It also declines to predict the bar exam, and its words on that are short: "Nobody can. Study everything." Its role is to add practice questions alongside a course.